**Why `output_config.format` rejects citations**

`output_config.format` enables JSON outputs on the Claude API, holding Claude's response to a JSON schema. It is incompatible with the citations feature, and a request that enables both gets a 400 error. The reason is structural: citations work by interleaving citation blocks with text, and that layout conflicts with strict JSON schema constraints on the response.